When `fallback_has_prefill_claim` is `true` and server tools already ran before a refusal, the fallback credit token has one valid use: a retry that continues the partial response. Continuing means appending the refused `content` as a single assistant message at the end, minus tool calls without results and trailing whitespace. Fallback credit is a Claude Messages API beta (`fallback-credit-2026-07-01`) that cheapens retries on another model. Any retry that does not continue the response can run those server tools a second time and bill for them again.